**Q: Our organization is set to zero data retention, and calls to Claude Fable 5.2 return `400 invalid_request_error`. Would dropping back to an older Fable get around it?**

Not by itself. Claude Fable 5.2 (`claude-fable-5-2`) and Claude Fable 5.1 (`claude-fable-5-1`) are both Covered Models, a status that requires 30-day data retention. A zero-data-retention (ZDR) organization calling either one on the Claude API gets `400 invalid_request_error`. Going back further doesn't help, since ZDR organizations get the same error on Claude Fable 5 (`claude-fable-5`).

For Claude Fable 5.1 there is one stated exception: ZDR is possible if Anthropic expressly authorizes it. Because the error comes from the organization's retention setting, changing the prompt won't clear it.